Scheduled tasks in Claude Cowork, a paid-plan feature that runs work on a recurring basis, commonly serve five purposes. Daily briefings summarize Slack messages, emails, or calendar events from the past 24 hours. Weekly reports compile data from Google Drive, spreadsheets, or connected tools into a formatted summary. Recurring research tracks topics, competitors, or industry news on a regular cadence. File organization periodically sorts, cleans up, or processes files in a designated folder. Team updates generate status updates or standup summaries from project management tools.